**Does any session on the EFS transcripts or review role get to delete things, and what's off limits?**

In the Enterprise Frontier Safeguards (EFS) Terraform setup for Amazon S3, a source identity names each session's job.

The transcripts role uses `anthropic-efs-transcripts`, `anthropic-efs-transcripts-removal` and `anthropic-efs-transcripts-check`. It writes, lists and permanently deletes under `transcripts/`, yet can never read a transcript.

The review role uses `anthropic-efs-review-cases`, `anthropic-efs-review-responses` and `anthropic-efs-review-removal`. Deletion belongs to the removal identity alone, whose only S3 actions are listing versions and deleting review cases, summaries and notices. The other two identities each hold every remaining grant of the role. Reading a transcript, or writing, changing or deleting your responses, is beyond the review role.